Enterprise Frontier Safeguards is an Anthropic offering that was in public beta when Anthropic announced Claude via AWS AI Factories. In that announcement, Anthropic said the safeguards will be available to customers of the on-premises offering, in which inference runs entirely on infrastructure in the customer's data center and prompts and outputs stay in the customer's own environment.